The mere arrival of a finding against a supplier is not permission to look for an alternate source. In the claude-for-manufacturing plugin, `supplier-quote-request` may receive a supplier-caused flag from `root-cause-capa` while that flag is still a `draft`, and a draft is something to review rather than act on. The skill is forbidden to read approval into the flag's existence. Sourcing begins only on an `approved` flag, and the field that gates the whole payload in this way is `approval_state`.